**Sorting inputs and tools for a translation agency**

"Clients only upload documents, so where is the risk?" asked a developer at a translation agency whose agent can also edit files and send finished work onward.

Security guidance for Claude Managed Agents (beta) defines two categories to check against each other.

**Untrusted input** is any text a person outside your team can write: uploads, emails, support tickets, webpages, search results, repository files, MCP server results, custom tool results carrying outside text, and end-user messages that you relay.

**Powerful tools** are `bash`, `write`, `edit`, `web_fetch` and `web_search`, MCP tools and custom tools that write or send data, and any tool that uses a credential.

The risk lies in the combination, since untrusted text can tell the agent to use a powerful tool it holds. A client's upload is untrusted, and both `edit` and the sending tool are powerful, so the developer should review this agent's tools and credentials.